Sometimes a Claude API request that carries a developer's schema ends without the output ever conforming to it. Such output should be thrown away, and the application should not execute any tools based on it. The response identifies this outcome in `stop_reason`, the field that explains why generation ended, by setting it to `"schema_enforcement_failed"`.